A turn, as web fetch's `max_uses` limit in the Claude Messages API counts it, can cover more than one request. A request continues the current turn in two cases: it resumes after `pause_turn`, or its last message contains only `tool_result` blocks. Fetches made by earlier requests in that turn count against the limit. Fetches that Claude ran from code execution through dynamic filtering in those earlier requests are excluded. Resuming with a resumption token (Resumable Messages, in beta) works differently, with the limit applied per request.